Nadia automates onboarding at an events company, and her script prepares each new event's Slack channel for Claude. The script sometimes retries, and colleagues occasionally set a channel up by hand first. She needs to know whether running the step twice causes trouble.

The step is this call in the Claude API's beta Organization endpoints, which sets a Slack channel up for Claude Tag and returns the channel with its identifier:

```
POST /v1/organizations/claude_tag/slack_channels
```

The request can be repeated, because a channel that is already set up is returned as the existing channel. This holds however the setup came about: in claude.ai, by Claude's first use in the channel, or by an earlier request. Nadia's script can send the call without first checking the channel's state, then read the identifier from the response.